Construction bids take days to draft, and an estimating firm's C# developer wants to give Claude a tool that is still in beta. She has wrapped tools in `ToolUnion` for ordinary requests and wonders what the beta request expects.

In the Anthropic C# SDK, the beta `MessageCreateParams` from `Anthropic.Models.Beta.Messages` takes tools as an array of `BetaToolUnion`. The `Tools` property sits beside `Model`, `MaxTokens`, `Betas` and `Messages`, and the request goes through `client.Beta.Messages.Create`.

```csharp
using Anthropic;
using Anthropic.Models.Beta.Messages;

AnthropicClient client = new();

var response = await client.Beta.Messages.Create(new MessageCreateParams
{
    Model = "claude-opus-5-6",
    MaxTokens = 4096,
    Betas = ["<beta-flag>"],
    Messages = [ new BetaUserMessageParam { Content = "Draft the bid summary." } ],
    Tools = new BetaToolUnion[] { new BetaSomeTool { ... } },
});
```

`BetaSomeTool` is a placeholder. She replaces it with the feature's actual beta tool class, such as `BetaAdvisorTool20260301` for the advisor tool, and swaps `<beta-flag>` for that feature's flag.